Kenji leads engineering at a game studio on a Claude Enterprise plan. He wants the studio's interns to work under tighter restrictions on models in Claude Code than the senior staff do, and he asks whether such a restriction will follow the interns into every kind of session.

It will not. With group-based Claude Code settings, an Enterprise Owner can give each group its own server-managed settings, but a group's model limits apply only in local sessions. If the studio puts its interns in a group and sets model limits for that group, those limits take effect when an intern works in a local Claude Code session. Kenji should not count on the group's model limits for any session that isn't local, and he should plan with that boundary in mind.